**Q: When our GitHub Actions build breaks, I'd love Claude Code to start a session automatically. How would I set that up?**

Create a routine (a saved prompt, repositories and connectors) at claude.ai/code/routines, add an API trigger, and store the URL and token it gives you as secrets. Then add a step guarded by `if: failure()`:

```yaml
- if: failure()
  env:
    ROUTINE_FIRE_URL: ${{ secrets.ROUTINE_FIRE_URL }}
    ROUTINE_FIRE_TOKEN: ${{ secrets.ROUTINE_FIRE_TOKEN }}
  run: |
    curl -X POST "$ROUTINE_FIRE_URL" \
      -H "Authorization: Bearer $ROUTINE_FIRE_TOKEN" \
      -H "anthropic-version: 2026-10-21" \
      -H "Content-Type: application/json" \
      -d "{\"text\": \"CI failed: $GITHUB_WORKFLOW run $GITHUB_RUN_ID on $GITHUB_REF\"}"
```

The step calls the experimental routine fire endpoint on CI failure and passes the workflow, run ID and ref as context. It needs a claude.ai Pro, Max, Ultra, Team or Enterprise plan with Claude Code on the web enabled.